# Permission modes in Claude Code: the values of `permissions.defaultMode`

A permission mode decides how much Claude Code does on its own before it stops to ask you. The setting `permissions.defaultMode` chooses the mode that new sessions begin in. It has no value out of the box, and while it stays unset, the built-in default of the surface you are using applies.

```json
{
  "permissions": {
    "defaultMode": "acceptEdits"
  }
}
```

The key takes one of seven strings:

- **`"default"`** lets file reads inside your working directories, along with some other actions, run without a question. **`"manual"`** is another name for the same mode.
- **`"acceptEdits"`** extends that to file edits and to common filesystem commands such as `mkdir` and `mv`.
- **`"plan"`** has Claude Code read and plan.
- **`"auto"`** removes routine prompts. In their place, a background classifier looks at actions such as shell commands and network requests before they run and checks that they align with what you asked for.
- **`"dontAsk"`** automatically denies each call that would have prompted, although a mod you installed can still approve some of them. Pre-approved tools, file reads inside your working directories, and other actions that need no approval keep running. Reads from network paths are the exception.
- **`"bypassPermissions"`** runs everything without asking.

Permission rules sit on top of whichever mode is active. A `deny` rule blocks a matching call in all of them, so even `bypassPermissions` does not override it.

Two values carry a placement condition: `auto` and `bypassPermissions` have no effect from project or local settings and belong in `~/.claude/settings.json`.